**How the ActiveCampaign listing describes the platform**

ActiveCampaign, in its connector listing in the Claude marketplace, is called "the AI marketing platform for growing businesses." The phrase is the listing's own characterization of the platform. It appears in the sentence that invites users to connect ActiveCampaign to Claude so that they can organize contacts, add tags, and put their customer data to work.